**A review checklist with four items left over**

After every agent setting has been configured, a security review still has open questions. What is each key permitted to do at the service that issued it? How are your custom tools secured? What about the MCP servers you run, and any infrastructure you host yourself? Key permissions must be narrowed at the issuing service. All four items lie beyond what the security settings of Claude Managed Agents (beta) limit or secure.